A slightly lower bill does not justify adopting a prompt edit, effort cut or model swap in a Claude app. During an eval-driven cost search, the saving over the current configuration has to strictly exceed an amount registered before round 1. It also has to be computed on the pricing basis declared up front, since one run's reported cost can diverge severalfold across bases. This requirement is the cost-margin adoption gate.